**About 10 to 15 minutes and roughly a dollar**

Someone budgeting for a hands-on run of Anthropic's content moderation example can expect about 10 to 15 minutes of running time and a cost on the order of a dollar. That estimate applies to a default run, where evaluation is limited to 2 samples per domain. It is given in the README of "Content policy enforcement with Claude" and refers to `guide.ipynb`, the notebook in `capabilities/content_moderation` of the claude-cookbooks GitHub repository.